A brief, a knowledge graph, a newspaper and a timeline are the four forms named in the render tools of a Claude marketplace news connector. The exact identifiers are `render-timeline`, `render-newspaper`, `render-knowledge-graph` and `render-brief`. These four are part of 中央社新聞 CNA TAIWAN NEWS, which lets Claude query the proprietary database of Taiwan's CNA (中央社).